**Code review: replacing a vault credential from inside the sandbox**

*Context:* Claude Managed Agents (beta, header `managed-agents-2026-04-01`). The script under review runs in a `limited` cloud sandbox with an API key from the session's organization. Its plan, in pseudocode:

```
step 1: delete the old mcp_oauth vault credential
step 2: create a new mcp_oauth credential that includes a refresh block
step 3: validate the new credential
```

**On step 1.** The sandbox restrictions do not stop this call, and that is the danger. With a key from the session's organization, requests that read, archive or delete vaults and vault credentials are unaffected. Once the credential is deleted or archived, it can't be used again. Doing the same to a whole vault has that effect on each credential in it.

**On step 2.** This already returns 403, and swapping in a key from a different organization gives the same 403. The script would end with the old credential gone and no replacement.

**On step 3.** Validation of an `mcp_oauth` credential is already rejected from the sandbox as well: 400 for this key, and 400 or 403 for another organization's key.

**On the author's proposal to drop `refresh`.** An `mcp_oauth` or `static_bearer` credential created without that block is still a restricted call. It returns 403, with a later start date for the session organization's keys. The same is true of `environment_variable` credentials, of vault creation and updates, and of edits limited to `display_name` or `metadata`.

**Requested change.** Make both the delete call and the create call from your own machine, CI or servers, and move validation out of the sandbox too.